When a piece of code must differ between modern .NET and `netstandard2.0` in the official C# SDK for the Claude API, only that piece should sit inside a preprocessor conditional. Symbols ending in `_OR_GREATER` are easy to get wrong, so anyone using one should first confirm which targets define it. The repository's CLAUDE.md, in anthropics/anthropic-sdk-csharp, names the preferred pair of directives as `#if NET` and `#if !NET`:

```csharp
#if !NET
// only the fragment that differs
#endif
```